# One file, several copies

A file in a Claude Enterprise organization can exist in more than one place. The Compliance API's Delete file endpoint handles both chat files and project files, needs a Compliance Access Key with the `delete:compliance_user_data` scope, and deletes permanently. It does not reach every copy.

**The copy kept for running code.** When a user uploads a file to a chat that has code execution turned on, the chat keeps a copy for running code. Delete file leaves that copy alone. To delete it, delete every chat that uses the file.

**The copy in a cloud session.** A chat can continue in a session in the cloud, and that session can hold its own copy of the file, which also survives Delete file. Deleting the chat deletes the sessions that were started for it. If those sessions started further sessions, the further ones stay.

**The shared file.** Sharing gives no protection to a file that Claude gave a user. Given that file's ID, Delete file deletes it even while another chat or project uses it. The call works whether the chat still exists or has been deleted, and a file that was already deleted answers 404.

**The project attachment.** In the new projects experience, where a project is one ongoing conversation in which Claude starts a thread per task, every save of a file assigns a new ID. Delete file needs the current one, which List project attachments supplies. Export the file first if it must be kept. After the call succeeds, the API no longer returns the attachment and the stored content is then erased. Content can still remain: a project holds its own copy of a file attached to a message, and deleting that copy can leave the user's upload.